A technical writer is compiling a maturity chart of Model Context Protocol (MCP) add-ons from old folder names. He marked everything in a `stable` folder as settled and everything in a `draft` folder as unfinished.

Those older names mislead, and SEP-3392 (Extension Lifecycle, Final, created 2026-09-25) gave the directories defined meanings. Two of his entries need correcting.

`ext-auth` keeps hosting several extensions, and each is classified Stable. Its `specification/stable/` and `specification/draft/` directories held different extensions. Both move under `specification/stable/`, and each gets its own `draft/` directory for proposed changes.

`ext-skills` goes the other way. Its `specification/stable/` directory only meant "the released revision", so the extension is classified Beta and its specification moves to `specification/beta/`. As a Beta extension it may still make breaking changes with Extension Maintainer approval alone.